`/v1/organizations/external_keys` is the Claude Admin API path for external keys, the resource behind customer-managed encryption keys (CMEK). Two operations are available in the Python SDK, `client.beta.organization.external_keys.create` and `client.beta.organization.external_keys.validate`. TypeScript spells the sub-resource `externalKeys`. Unlike members, invites or workspaces, this resource has no listed `ant` CLI command, so work with it through an SDK or through raw HTTP requests.